Project tag requests in the Admin API read or set labels such as `cost_code` on claude.ai projects, but several kinds of project answer them with a `404` error:

- Projects protected with trusted devices
- Projects that have been deleted
- Projects that belong to another organization
- Projects that claude.ai creates for a feature of its own

The list isn't exhaustive, and other projects can return the same error. Archived projects aren't on it, since their tags can be read and set normally. The project tag endpoints are in beta for eligible Claude Enterprise organizations.